**I'm new to vision requests. How many screenshots can I put in one Claude API call? An old blog post said 100.**

That figure changed on March 13, 2026, when Anthropic raised the media limit from 100 to 600 images or PDF pages for each request. The higher number had one condition: it applied when using the 1M token context window. On the same day, that window left beta for Claude Opus 4.6 and Claude Sonnet 4.6, with no beta header required. A set of 350 screenshots, which exceeded the old limit of 100, fit within the media limit of 600 for a single request using the 1M window.